Because adaptive thinking never switches off on Claude Opus 5.6 or Claude Fable 5.2, a developer manages thinking depth and request cost mainly by choosing a token-spending level. Left unset in the Messages API, that level is `medium` on Claude Opus 5.6, the model for long-running agentic coding and knowledge work, and `high` on Claude Fable 5.2, the model for demanding reasoning and long-horizon agentic work. The setting is the effort parameter, and both models accept every one of its five levels, from `low` to `max`.